**Seven SDK features behind one multi-agent system**

A developer who wants Claude Code's capabilities in a programmatic, headless agent can combine seven building blocks: the Bash tool for running scripts, CLAUDE.md for persistent memory, output styles for different audiences, plan mode for planning before acting, slash commands as shortcuts, hooks for guardrails, and subagents for specialized tasks. A worked Python example that uses all seven is the Claude Cookbook's chief of staff notebook from September 12, 2025. It refers to the SDK as the "Claude Code SDK" while importing from `claude_agent_sdk`.